The FY 2026 ICD-10 release is the edition that Claude's ICD-10 connector serves. It became effective October 1, 2025, and it applies to patient encounters and discharges through September 30, 2026. The release includes over 550 diagnosis code changes, made up of 487 additions, 28 deletions and 38 revisions.